**List chats (`GET /v1/compliance/apps/chats`)**

List chats is one of the Claude API's compliance endpoints. It returns metadata about chats and offers filters for targeted compliance review. A request can narrow the results by user, organization, project, creation time or update time, and the results are paged with cursors.

```http
GET /v1/compliance/apps/chats
```

Some filters depend on each other. The project filter `project_ids[]`, for example, works only together with the user filter `user_ids[]`.